An infrastructure engineer wants his Claude Code plugin to check work tightly on some repositories and loosely on others. He also wants to see which values the script actually picked up when it runs.

Both needs appear at the end of the complete parsing example in the plugin-settings skill, part of Anthropic's plugin-dev toolkit. With values loaded from the `.claude/my-plugin.local.md` settings file or from defaults, the script logs the configuration to stderr and then branches on the `mode` setting:

```bash
echo "Configuration loaded: mode=$MODE, max_size=$MAX_SIZE" >&2

case "$MODE" in
  strict)
    # Strict validation
    ;;
  standard)
    # Standard validation
    ;;
  lenient)
    # Lenient validation
    ;;
esac
```

The names `strict`, `standard` and `lenient` are the sample's modes, each matching a level of validation. The branches hold only comments, which leaves the engineer to write the checks for each level. The default mode in the example is `standard`.